**Timeline: oversight of a trial from start-up to archive**

This sequence follows the guidance that the clinical-trial-protocol skill in Anthropic's anthropics/healthcare GitHub repository gives Claude for drafting protocol Sections 10.7 to 10.9.

**Start-up.** The site initiation visit takes place before the first participant is enrolled, and all investigators and coordinators attend a site initiation meeting. The training list covers the protocol (procedures, eligibility, endpoints and safety), the electronic case report form (eCRF) system, and administration of the intervention, especially for devices. ICH-GCP (good clinical practice) training is required for all study staff. The study database goes through user acceptance testing before go-live.

**While the study runs.** Periodic monitoring visits are scheduled by risk and enrollment rate: semi-annually or annually when risk is low, quarterly or semi-annually when it is moderate, and monthly or quarterly when it is high. Data queries arise in two ways, since the system generates automated ones and the monitor raises manual ones during visits. The site either corrects the data or provides an explanation, and the monitor or data manager closes the query after review.

**End of the study.** The close-out visit occurs after the last participant completes the study. The database is locked for analysis once all queries are resolved and monitoring is complete.

**After study closure.** Records are archived according to sponsor procedures. They include regulatory documents (protocol, amendments, informed consent form versions, institutional review board approvals and FDA correspondence), source documents, case report forms, monitoring reports, safety reports and the final study report. Sites are notified when the records may be destroyed.

Protocols drafted with the skill are preliminary, and its README requires professional consultation.